**Q: Whenever Claude goes quiet in a Slack thread I hit `!restart`, like refreshing a page. It resumes the job afterward, doesn't it?**

It doesn't. In Claude Tag, this command archives the current session and starts a fresh one:

```
@Claude !restart
```

The new session still reads the thread, but whatever the old one was midway through is abandoned, and there's no way to resume it. A silent session may still be working through a long task, so treat `!restart` as a last resort for silence that has stretched well past what the task should need. Check with `@Claude !status` first. Starting a new thread and restating your request also works as a way to begin again.